Porting a Messages API integration to Google Cloud may require an older web search version. Suppose the integration uses `web_search_20260318` on the Claude API for dynamic filtering, the code-based trimming of results that Claude 4.6 and later models and Claude Mythos Preview support. On the Google managed offering, that filtering is absent and the request has to use the basic `web_search_20250305` tool, which works with all models there. The offering with this restriction is called Claude Models on Google Cloud (Google managed).